Claude Design, Claude Slides, and Claude Docs turn on by default on October 15, 2026, except in HIPAA-enabled organizations. The other two Claude Artifacts tools, Claude Dashboards and Claude Motion, stay off until an admin enables them. Admins can manage each of the five tools in Organization settings > Artifacts.